A published skill in Claude, one accepted into the library of a Team or Enterprise organization, is managed by that organization. Its creator updates it by publishing again. The new version passes through the same review, and everyone who uses the skill remains on the approved version until the update receives approval.